**Where a listed MCP App shows up**

A tile of its own or an item in the **New** menu: these are the two places on Claude's Artifacts page where a listed MCP App appears. A developer looking for confirmation should check both, using Claude on the web at claude.ai/artifacts, and should refresh the connector's tools list before opening the page. Finding the app in either place confirms that Claude picked up the tool's global entry point, the mark that allows people to open the app without asking Claude.